**When MCP calls for TypeScript or Python**

Knowledge of TypeScript or Python is needed only by those building their own Model Context Protocol (MCP) server, a job Anthropic described on October 31, 2025 as taking some work without being too complex for people who know either language. Most mainstream tools, Anthropic said, are covered by a growing library of ready-made integrations that a user browses, installs and authenticates without writing code. Those integrations are Claude Connectors.